Not eligible for ZDR (zero data retention), with data kept for as long as 30 days: these terms apply to the Claude Platform feature that has Claude's scripts invoke a developer's tools. The reason is architectural, since the scripts execute in code execution containers and the feature is built on those containers. The feature in question is programmatic tool calling.